**Usage in the new version of Claude projects (beta)**

The new version of Claude projects (beta) draws from the usage included in the user's plan, the same way any other use of Claude does. In this version, Claude breaks a project's work into parallel threads that run in the cloud. Running several of those threads at once consumes the plan's usage faster.